To see the Claude Code settings of an SSH host from inside Claude Desktop, open Settings and go to the `settings.json` page, which began listing saved SSH connections in v18.35363.2 on 2026-12-04. The list's absence has three possible explanations in that release's conditions: a HIPAA restriction applies, `allowedWorkspaceFolders` is set, or the app is a third-party deployment.